**What the Computed-Figures Rule Adds and What It Leaves Alone in Claude for Manufacturing**

The file `shared/computed-figures.md` in Anthropic's Claude for Manufacturing plugin introduces the figures block, a table with one row for each number a skill reports. Several of its provisions concern how that block fits with the plugin's existing outputs and rules.

| Situation | What the figures block does | What stays the same |
|---|---|---|
| The skill already emits "the structured data behind the report" | Becomes part of that data | The skill still emits its structured data |
| A controlled document goes to a customer or supplier | Stays on the internal side | The document goes out without the block |
| A figure cannot be read | Carries a row giving the reason | The figure is reported unreadable and never guessed |
| A rate comes from an `MFG_*` variable or the plant profile | Names the rate's source | `secret-config.md` applies, so the value shows only where the audience rule allows |
| A computed result suggests changing data | Reports the figure | The change still needs the user's approval, since computing a figure is not applying a fix |

Sessions without code execution are treated separately. The block is normally produced by code, so a skill that had to count by reading marks the block, and any figure that matters, with "counted by reading, not computed — verify before relying on it." It never passes a hand count off as a computed one. The file frames this as another of the plugin's files, `absent-is-not-zero.md`, extended from the data to the method, and it reasons that a number openly marked unverified has use while an unverified number disguised as computed is worse than none.